A compile error after writing out an `anthropic` type field by field in braces is expected: the beta Rust SDK for the Claude API doesn't permit struct literals. Construct the value through the SDK's methods. When the type has several required fields, begin with `builder()` and finish with `build()`. To set something optional, call the setter named after that field, as `params.system("Be brief.")` does for `system`.